# How to build and pack a desktop extension for Claude Desktop

This procedure produces an MCP Bundle (MCPB): a `.mcpb` zip archive that holds a local MCP server together with its `manifest.json`, and that Claude Desktop installs in one click, the way a browser adds an extension. Settle the language and the target platforms before writing code.

**Language.** Node.js is strongly recommended. Claude Desktop includes it on both macOS and Windows, so your users need no separate runtime. It also has the best compatibility and reliability with Claude Desktop, and its MCP SDK support is extensive.

**Platforms.** Claude Desktop runs on macOS, identified as `darwin`, and on Windows, identified as `win32`. You state which of them your bundle supports in the `compatibility` section of `manifest.json`.

1. Install the MCPB CLI, the command-line tool that generates the manifest and packs the bundle.

```bash
npm install -g @anthropic-ai/mcpb
```

2. Write your server as a stdio MCP server with the MCP SDK, the npm package `@modelcontextprotocol/sdk`.

3. Generate the manifest.

```bash
mcpb init
```

4. Pack the server and the manifest into a `.mcpb` file.

```bash
mcpb pack
```

5. Double-click the generated `.mcpb` file to install it in Claude Desktop, and test it there. Run your tests on macOS and on Windows, even if you do most of your development on only one of them.

Before you distribute the bundle, review the testing and best-practices guidance in the MCPB README, which is in the repository at https://github.com/modelcontextprotocol/mcpb.